The custom text at the bottom of Ingrid's Claude Code window sits further left than she likes. As a technical writer who cares about alignment, she has been adding leading spaces inside her script's `echo` line to push it over.

The Claude Code status line has a setting for this. The optional `padding` field of `statusLine` adds extra horizontal spacing, measured in characters, to the status line content. Its default is `0`.

```json
{
  "statusLine": {
    "type": "command",
    "command": "~/.claude/statusline.sh",
    "padding": 2
  }
}
```

One detail affects how Ingrid reads the number. The padding comes on top of the interface's built-in spacing, so it controls relative indentation. A value of `2` adds two characters to the existing spacing and does not set an absolute distance of two characters from the terminal edge.